**An agent's history has grown too long: who should trim it?**

Letting the Claude API do the trimming is the better choice on models with preserved thinking, such as Claude Sonnet 5.5 or Claude Mythos 5.1, where each thinking block is tied to the system prompt, tools and messages that preceded it. Client-side rewrites of earlier turns invalidate later reasoning, whereas server-side work does not count as an edit. The two features to reach for are server-side compaction and context editing. One limit applies: a threshold compaction block restarts only the check on `messages`, so re-rendering `system` or changing `tools` afterward still causes a mismatch.